To begin working on a project with Anthropic's agentic coding tool after installation, a user opens a terminal, moves into that project's directory, and enters one word:

```bash
claude
```

This launches Claude Code. It is the second and final step of the "Get started" instructions in the Claude Code README, following the install step.